**Moving to a newer tunnel version**

The platform team at a hotel chain connects Claude to its booking system through an MCP tunnel in Claude Enterprise. A newer version of the tunnel software is available, and one engineer proposes typing the new version into the command they use for everyday setting edits.

A new release has a different starting point: the procedure called "Upgrade to a new release". It verifies and prepares the release, and then hands over to the general steps for applying a change, which roll an edit out to the running tunnel stack.

The order is therefore upgrade first and deployment second. The deployment steps depend on that order. With Argo CD, for example, the new chart is set only after the upgrade's checks pass, and with `kubectl apply` the chart is rendered from a version and digest that were verified.